The client code compiles, so the developer of a property-maintenance ticket router is tempted to point live traffic at the new setup tonight. The router is migrating from Claude Models on Google Cloud (Anthropic managed) to Claude Models on Google Cloud (Google managed), and swapping the client is only part of that move.

Confirm that the project and the identity making the calls meet the access requirements, which include an IAM role with the `aiplatform.endpoints.predict` permission and Google Cloud credentials. Compare the features that the router uses with those the Google managed offering doesn't support, such as the Files API, the Message Batches API, and the `fallbacks` parameter. Send a test request to verify the setup, and only then run the router's own code. Before production traffic moves, read about the rate limits, which Google Cloud manages for this offering.